A Lambda function running as a role named `inference-worker` in account `123456789012` gets an STS token that identifies it as `arn:aws:iam::123456789012:role/inference-worker`. AWS STS `GetWebIdentityToken` puts the calling role's ARN, shaped `arn:aws:iam::<account>:role/<role-name>`, into the token's `sub` claim. To let that function reach the Claude API through Workload Identity Federation (WIF), the developer copies the ARN into the federation rule that grants access. The field that receives it is `subject_prefix`, inside the rule's `match` object.

```json
"subject_prefix": "arn:aws:iam::123456789012:role/inference-worker"
```